**Controls missing from the page read**

Video player controls or rows of a heavily virtualized list may be visible on screen and yet have no useful node in the accessibility tree. The same often goes for canvas interfaces, remote-desktop surfaces and elements in cross-origin iframes. With no element tag to cite, `claude-sonnet-5` looks at the page through the `screenshot` and `zoom` members and clicks by pixel position. This is the coordinate fallback of Claude's browser use tool (`browser_toolset_20260801`), and it leaves your application responsible for deciding which frame each coordinate lands in.